**Our ineligible customers already run in a linked Google Cloud project. Can Anthropic exempt it from ZDR, and what's the catch?**

You can ask for that if you haven't yet accepted the Platform Zero Data Retention terms. On Claude Models on Google Cloud (Google managed), your Anthropic account team can be asked to keep zero data retention (ZDR) off a linked project, which spares you from creating a new one.

Two conditions come with it. The whole project then has to meet the 30-day data retention requirement of the models it uses, not only the ineligible customers' requests. You also have to wait for the account team's confirmation and accept the terms only after you have it.